One click of approval is what stands between a Claude Cowork user and a plugin's skills, the playbooks that guide Claude step by step. After that approval, skills can be used one at a time or as a chain within a workflow. Should the user want it off or gone, settings offers the option to disable or remove it at any time. That is how Claude Cowork plugin installation works.